# Decision guide: where to start when deploying Claude apps gateway on AWS

Several starting points exist for running Claude apps gateway on AWS with Amazon Bedrock as the upstream. Most of them are tied to the `examples/gateway/aws` directory of the anthropics/claude-code GitHub repository. That directory is a working example, not a supported production deployment, so whichever of its files you choose must be adapted to your own environment.

**If you want to read through the deployment,** open the walkthrough at https://code.claude.com/docs/en/claude-apps-gateway-on-aws.

**If you want the walkthrough as a script,** use `setup.sh`. It scripts the walkthrough from start to finish through the `aws` CLI, the AWS command-line interface.

**If you prefer Terraform,** look in the `terraform/` directory, which provisions the full architecture. It uses a two-pass apply, meaning the apply happens in two passes rather than one. The procedure is described in `terraform/README.md`, so read that file before applying.

**If you want samples for other environments,** turn to the related samples that AWS maintains for various customer environments. They live in a separate GitHub repository, aws-samples/anthropic-on-aws, at https://github.com/aws-samples/anthropic-on-aws/tree/main/claude-apps-gateway.

| Starting point | What it offers |
|---|---|
| Walkthrough | Documentation on code.claude.com |
| `setup.sh` | The walkthrough scripted via the `aws` CLI |
| `terraform/` | The full architecture, by two-pass apply |
| aws-samples/anthropic-on-aws | AWS-maintained samples for various customer environments |